Daniel finished a long refactor in a Claude Code cloud session, a session that runs on cloud infrastructure, and wants to continue it in his laptop's terminal. His CLI is signed in with the API key he uses for scripts, and pulling the session down isn't available to him.

The command he wants is `claude --teleport`, which brings a cloud session into the terminal. It requires claude.ai subscription authentication, so an API key or a Console account won't do. Daniel switches logins in his shell:

```bash
claude auth login
```

He signs in with claude.ai, using the same account that ran the cloud session, and runs `claude --teleport` again. A colleague who signs in to claude.ai through an organization has a different case: she should ask an Owner whether cloud sessions are turned on for that organization.